Omar runs a small bakery and wants to sponsor a charity. Some days he thinks about hunger relief, other days about something close to his neighborhood, and sometimes he only has a word in mind, such as "literacy." He has been opening a different directory site for each kind of search.

Claude's Benevity connector, which links Claude to Benevity's nonprofit database, handles all three approaches. Claude can search nonprofits by cause, by location, or by keyword, and the keyword search covers both local and international organizations. On any paid Claude plan (Pro, Max, Ultra, Team, or Enterprise), Omar can enable Benevity in Settings > Connectors and then phrase his request around a cause, a city, or a single term.